A fleet's live data held in MyGeotab can be brought into Claude through a plugin in the Claude marketplace on claude.com. Its tagline names three kinds of work: "Bring your fleet into Claude — analyze, manage, and act." The plugin with that tagline is MyGeotab MCP, and its page is at claude.com/marketplace/plugins/mygeotab-mcp-prod.